**Incumbent: why its absence matters early in the walk**

The incumbent in a Claude model × effort staircase walk is the passing cell currently recorded as best, and its cost caps which cells get probed afterward. No incumbent exists until some cell clears the quality floor. During that opening phase, each failure on the top model row moves the walk right to a higher effort with no cost limit, by construction. The entry cell itself is the top tier's cheapest, but the steps after it are the price of using that row as a regime probe.